**We don't publish our source code. I figured the MCP Registry is open-source only, so we're out, right?**

You're not out. The MCP Registry (currently in preview) accepts closed-source MCP servers as well as open-source ones. The test is public availability, and meeting either of two conditions is enough:

- The installation method is publicly available, such as an npm package or a Docker image on a public registry.
- The server itself is publicly accessible, such as a remote server that isn't restricted to private networks.

A closed-source remote server that meets the second condition can have its metadata published. Private servers, those that only a narrow set of users can access, are not supported.